**How do I build the event that interrupts a Managed Agents session with Anthropic's Go SDK v2? It has no data to fill in.**

Set the union's field to a pointer to the empty params struct:

```go
anthropic.BetaManagedAgentsEventParamsUnion{
	OfUserInterrupt: &anthropic.BetaManagedAgentsUserInterruptEventParams{},
}
```

The earlier helper, `BetaManagedAgentsEventParamsOfUserInterrupt`, accepted nothing but `type_`. Once that one-value field became a constant in v2 (Claude API version 2026-10-21), the helper was removed. Three more beta constructors went for the same reason: `BetaManagedAgentsCredentialNetworkingParamsOfUnrestricted`, `BetaOutputBehaviorParamOfCreateNew`, and `BetaManagedAgentsMultiagentRosterEntryParamsOfBetaManagedAgentsMultiagentSelfs`. Replace each the same way, by pointing the matching union field at its empty struct.